Priya built a remote MCP server for her team's recipe-planning service. Signing in works when she connects from claude.ai in her browser, but her colleague, who works in a terminal with Claude Code, is rejected right after approving access. Her authorization server allows a single return address.

That address is the OAuth redirect URI, the place the user is sent back to after sign-in, and the one Claude sends depends on the surface the user connects from. The hosted Claude apps (claude.ai on the web, Desktop, mobile, and Cowork) use one fixed callback URL, `https://claude.ai/api/mcp/auth_callback`. Claude Code uses a loopback redirect to the user's own machine, such as `http://localhost:3118/callback`, on a port that varies per session.

Priya's authorization server must accept both. She keeps the fixed URL registered and adds loopback redirects on any port for Claude Code.